A care coordinator with a sore wrist would rather speak her requests to Cowork than type them, and she also wants a summary job to run on her laptop every morning. She assumes both need a ticket to IT, because her Claude Enterprise organization has applied the HIPAA configuration, the setting that brings Claude Code (local mode) and Cowork (local mode) under its Business Associate Agreement (BAA) with Anthropic.

Once an Owner has turned on Cowork itself, no further Owner action is needed. Voice dictation, transcription, voice mode, and read-aloud are available and covered under the BAA. Scheduled tasks in Cowork and in the Code tab of Claude Desktop that run on the member's computer are also available and covered, so she can process protected health information with them. Scheduled tasks that run in the cloud are a different feature and are not available under the configuration.